Whether an application calls Claude on AWS, Google Cloud, Microsoft Foundry or the Claude API directly, it can handle a declined request the same way. The AWS options are Amazon Bedrock, including bedrock-runtime, and Claude Platform on AWS. For Google Cloud, Claude Models on Google Cloud counts in both its Anthropic managed and Google managed forms. Every one of these platforms lists as stable the practice of retrying a refused request on another model, where your code detects `stop_reason: "refusal"` and tries a second model.